Hana maintains the network for a manufacturing firm and has opened releases.claude.com on the office firewall. She now wants the company's Claude Desktop installs to look for new versions at that exact host.

The fitting setting is `updateViaUpdatesHost`, a boolean managed configuration key that Claude Desktop v1.26832.0 (2026-08-06) added. It makes the app check for updates on releases.claude.com. `updateViaUpdatesHost` is the MDM key name, used for plist or registry deployment. For a local configuration file or bootstrap remote configuration, the JSON path is `autoUpdate.viaUpdatesHost`:

```json
{
  "autoUpdate": {
    "viaUpdatesHost": true
  }
}
```

Hana deploys the form that matches how her machines receive their settings. The key first shipped in v1.26832.0, so she makes sure the fleet has reached that release.